At a university, an audiovisual technician named Oskar looks after lecture halls fitted with Cisco and Polycom equipment. He wants to script some of that work against Zoom and needs to know how the related permissions are organised.

The Zoom plugin in Anthropic's knowledge-work-plugins repository covers these endpoints under Conference Room Connector (CRC) in its granular scopes reference. CRC granular OAuth scopes all begin with the prefix `crc`. The reference sorts the endpoints into five groups: Account, API Connector, Cisco/Polycom Rooms, Participant and Room Template.

Each CRC endpoint is listed at two levels, `:admin` and `:master`, where the level is the last part of the scope. "Get a Room Template", for instance, appears with `crc:read:rooms_template:admin` and with `crc:read:rooms_template:master`. Oskar can pick the group that matches his task and find both versions of the scope for every endpoint in it.